**Ctrl+J keeps inserting a newline in the Claude Code prompt box in VS Code. How do I turn that off?**

Unbind the key in Claude Code's own keybindings file, `~/.claude/keybindings.json`, by setting `"ctrl+j": null` in the `bindings` object of the entry whose `context` is `Chat`. After saving, open the Command Palette (`Cmd+Shift+P` on Mac, `Ctrl+Shift+P` on Windows and Linux) and run **Developer: Reload Window**. This needs version 2.1.309 or later of the Claude Code VS Code extension. People who set the `CLAUDE_CONFIG_DIR` variable should edit the `keybindings.json` in that directory, since the file lives there for them.